**Q: How would I measure PR, guest posts, reviews and the like under Anthropic's `/campaign-plan`?**

The campaign-plan skill in Anthropic's marketing plugin groups these as earned channels and gives typical metrics for each of the five:

- **PR/media:** coverage, share of voice (your mentions versus competitors') and referral traffic.
- **Guest content:** referral traffic and backlinks.
- **Influencer/partner:** reach, engagement and referral conversions.
- **Community:** mentions, engagement and referral traffic.
- **Reviews/ratings:** review volume, rating and conversion lift.

Referral traffic appears for three of them (PR/media, guest content and community), while influencer/partner work is tracked by referral conversions instead.